**Q: We want Claude in use across the whole company, but we don't have the in-house people to plan that. Can the Claude Marketplace point us to outside help?**

It can. One of the three things customers can do in the Claude Marketplace is scale with service partners. According to Anthropic's announcement of September 23, 2026, you can connect there with a consulting partner or system integrator from the Claude Partner Network, which is the network that such firms join in order to appear in the marketplace. Anthropic named Accenture, Boston Consulting Group and Deloitte as examples. The stated purpose of working with one of these partners is to build your AI strategy and roll Claude out across your organization.